**Troubleshooting: quiet-agent reminders on the Claude API misfire**

This entry covers agent loops that count silent tool-calling steps and then send Claude a turn-scoped system message asking for an update. Such a message has `"role": "system"` and `"clear_at": "next_user_message"`, and the pattern is in beta.

**Symptom: the silent-step count is wrong and no thinking text ever appears.**
Check the `display` value in the `thinking` parameter. With `"omitted"`, all `thinking` blocks arrive empty, so a counter that inspects them cannot be trusted. Send `thinking={"type": "adaptive", "display": "updates"}` with the beta header `thinking-display-updates-2026-08-18`. In that mode a `thinking` block with text is a progress update and should count as the agent speaking.

**Symptom: Claude Sonnet 5.5 treats the reminders as suspicious.**
That model can take frequent text appearing after tool results for a prompt injection. Limit the number of reminders, and stop at two or three when the turn stays quiet regardless.

**Symptom: the beta isn't taking effect on Amazon Bedrock's bedrock-runtime.**
There the beta name belongs in the `anthropic_beta` array of the request body. Confirm that it is present in that array.

**Symptom: you are unsure whether your platform offers the pattern.**
Beta availability spans Microsoft Foundry, Claude Platform on AWS, Amazon Bedrock (including bedrock-runtime), the Claude API, and both the Google managed and Anthropic managed versions of Claude Models on Google Cloud.

**Symptom: turn-scoped system messages aren't available in your environment.**
Fall back to the system prompt, and put an instruction there asking Claude for regular updates during long turns.